**Q: I read a token from a file in binary mode and pass it straight into `extra_headers`. It worked until I installed `anthropic` 1.x, and now the Python client raises. What changed?**

Reading in binary mode gives you `bytes`, and version 1.x of the `anthropic` Python SDK raises an error when a request header value is `bytes`. Convert the value to a string with `.decode()` before the SDK sees it:

```python
# raises on 1.x when token is bytes
extra_headers = {"X-Gateway-Token": token}

# works on 1.x
extra_headers = {"X-Gateway-Token": token.decode()}
```

This is a breaking change from 0.x, so look beyond the one call that failed. Check the other places where your code supplies headers, such as `default_headers` and `with_options(default_headers=...)`, and decode every `bytes` value that you find.